`build-connector` is the skill Claude offers when an owner wants to use a tool that isn't connected or listed. As the report-pack skill in Anthropic's Small Business plugin describes it, `build-connector` checks the connector directory first. Otherwise it connects through Zapier. It never hand-builds against a raw API, according to the same description.